# Two engineers discuss deleting sessions

Priya and Tomás are building tooling on the Compliance API for their Claude Enterprise organization.

**Tomás:** I want a button that deletes one session. Which endpoint do I call?

**Priya:** There isn't one among the session endpoints. The local family, for sessions on users' machines, and the remote family, for cloud sessions, only read.

**Tomás:** Then our tool can't destroy a session by accident.

**Priya:** It can, indirectly. If it deletes a project in the new projects experience through the Compliance API, that project's remote sessions are deleted too.

**Tomás:** What else makes a remote session vanish?

**Priya:** Losing whatever it hangs from. When a user deletes one of those projects, the sessions of its conversation and threads go. When a scheduled task is deleted, so are the sessions its runs started. And a cloud session that Claude launched from a chat is deleted with that chat.

**Tomás:** Only when the user deletes the chat?

**Priya:** Also when our custom conversation retention period deletes it.

**Tomás:** Can we fetch the transcript afterward?

**Priya:** No. The remote session endpoints stop returning the session, and the Compliance API offers no way to recover the transcript.

**Tomás:** We also have Claude Tag in several Slack channels. Does that change the plan?

**Priya:** It adds an ordering rule. Before anyone removes a channel or disconnects a workspace, we export the Claude Tag transcripts we have to keep.

**Tomás:** And those exports replace the Slack history?

**Priya:** They don't. Claude isn't sent every Slack post, so if we need all of them, we keep the Slack history as well.